Claude Models on Google Cloud (Anthropic managed) supports Claude Managed Agents self-hosted sandboxes in beta, with one condition: you write your own worker. A worker is the process on your infrastructure that claims queued sessions and runs tool calls. On this platform it calls the Environments Work endpoints directly and authenticates with Google Cloud credentials.